**Q: I'm mocking Claude's RBAC group listing for tests. I figured a group lists its roles by name, like "admin". What do realistic values look like?**

Roles appear as IDs, not names, in the example response for List RBAC Groups (`GET /v1/organizations/rbac_groups`), a Claude API endpoint available only to Claude Enterprise organizations. The sample group is named "Engineering", and its `role_ids` array holds one ID that starts with `rbac_role_`. The group's own `id` starts with `rbac_group_`, its `type` is `"rbac_group"`, and its `source_type` is `"direct"`.

```json
{
  "id": "rbac_group_012rppKaSVsmTo6NqRDXQXNF",
  "name": "Engineering",
  "role_ids": ["rbac_role_016J8xVtKpDq3Wy9ZmN2hR4s"],
  "source_type": "direct",
  "type": "rbac_group"
}
```

That excerpt omits the `created_at` and `updated_at` timestamps, which the full sample also has, so add them to your fixture.